Dividing the monthly bill by the number of tickets gave a real estate listings site a suspiciously high price per sorted ticket. The same account also writes property descriptions, so the bill mixes two jobs.

The Claude Messages API reports consumption for each call. In Python, `message.usage` on the response holds the statistics for how many input and output tokens that one call used. Anthropic's ticket routing evaluation reads it straight after the request to Claude Haiku 5.5:

```python
message = client.messages.create(
    model="claude-haiku-5-5",
    max_tokens=2048,
    output_config={"effort": "low"},
    messages=[{"role": "user", "content": classification_prompt}],
)
usage = message.usage
```

The evaluation function returns `usage` with each result, and cost per classification is calculated from those input and output token counts. Declined requests keep their usage too, because some refusals are billed.